**Claude Code says `/ship is turned off right now`. It worked earlier in this same session. What changed?**

One possible cause is that `CLAUDE_CODE_DISABLE_SHIP` was set after your session began, for example under `env` in a settings file. That variable, which requires Claude Code v2.1.331 or later, turns off the pull request commands `/ship` and `/steward`. It can live in your shell or under `env` in a settings file, so look in both places. It can also be the variable named in a message beginning `Nothing started. Claude Code's built-in /ship is turned off while`. In either case, unset it, quit, start `claude` again, and rerun the command.